**Troubleshooting client settings for a Claude apps gateway**

These entries cover developer machines that connect to a Claude apps gateway through Claude Code's managed settings.

**The keys in `managed-settings.json` seem to have no effect.**
Find out whether the device also receives settings through Group Policy (Windows) or a configuration profile (macOS). In that case Claude Code by default ignores most of the keys in the JSON file. The fix is to repeat all of the file's keys in the policy or profile. Don't retire the file afterward: on Windows it remains usable by Claude Code when the registry can't be read.

**It isn't clear where a gateway sign-in key should live.**
`forceLoginGatewayUrl`, `gatewayInternalNetworks`, and `forceLoginMethod` set to `"gateway"` are honored from a managed source on the machine. The managed sources are `managed-settings.json`, the macOS plist, the Windows HKLM registry, and a policy helper.

**Claude Code exits at startup, even after the developer signed in.**
Inspect the settings that the gateway's policies deliver for `forceLoginMethod` or `forceLoginOrgUUID`. Either key in a gateway policy can cause this exit on a machine that has an API key, an auth token, or an `apiKeyHelper`. Delete both from the policy.

**Cowork stopped working in Claude Desktop signed in to claude.ai.**
Look for `allowedProviders` in `managed-settings.json`. Setting it to `["gateway"]` (Claude Code v2.1.285 or later) restricts sessions to the gateway, and Cowork and Code tab sessions have to match the list. Adding `"anthropic"` keeps Cowork working. Be aware that the same entry permits Claude Code sessions that connect directly to Anthropic.